Gumroad is an e-commerce platform on which digital creators sell digital products directly to their audience. The company is remote-first and cooperative, and its founder, Sahil Lavingia, leads it as CEO. In Anthropic's customer case study about Gumroad's use of Claude, Lavingia says, "Gumroad's remote-first culture and cooperative business approach make it special." He describes a model in which team members, customer support staff among them, contribute to product development.